Concertgoers request seat swaps from a ticketing bot on Claude Fable 5, which calls a function declared with `strict: true`. The on-call engineer is drafting a runbook for calls that go missing, arrive incomplete, or don't fit the schema, and is copying steps from Anthropic's strict tool use guidance.

Most of the two obvious passages should stay out of it. "When a call doesn't match" in Strict tool use and the troubleshooting entry "A strict tool call is missing or cut off" describe only models later than Claude 5.5. Claude Fable 5, like Claude Mythos Preview and other models numbered 5.5 or lower, isn't covered, and these models don't return the stop reason `schema_enforcement_failed`. Two items do belong in the runbook: the warning about when to run tool calls, which applies to all models, and the advice to run tools only at `tool_use`.